# The Lifecycle of an MCP Prompt

The Model Context Protocol (MCP) lets a server offer prompt templates, which are structured messages for a language model that a user selects in a client. In specification version 2026-07-28, the exchange has two basic phases and one optional one.

**Discovery.** The client sends `prompts/list`, and the server answers with the prompts it offers. Each entry is a prompt definition. Its `name` is the unique identifier, and four further fields are optional: `title`, a human-readable name to display; `description`, human-readable explanatory text; `icons`, an array of icons for user interfaces; and `arguments`, a list of arguments that customize the prompt. A list can be long, so clients SHOULD handle pagination.

**Usage.** Once a prompt is chosen, the client sends `prompts/get` and receives the prompt's content. Servers SHOULD validate the supplied arguments before they process the request.

**Change tracking.** This phase applies when the server declared `listChanged` in its `prompts` capability. It has four steps:

1. The client opens a stream with `subscriptions/listen`, setting `promptsListChanged: true`.
2. The server confirms with `notifications/subscriptions/acknowledged`.
3. When the set of prompts changes, the server sends `notifications/prompts/list_changed`.
4. The client repeats `prompts/list` and receives the updated prompts.

The notification signals that something changed, and the fresh `prompts/list` call is what delivers the new set. Client and server SHOULD both respect capability negotiation, and the relevant declaration from a server looks like this:

```json
{
  "capabilities": {
    "prompts": {
      "listChanged": true
    }
  }
}
```